**Q: Our GitLab runs on our own servers behind the company firewall. Can Claude Tag still connect to it?**

That depends on whether the instance has a public address. The Claude Tag GitLab connector, which gives Claude access to GitLab through the GitLab API using a personal access token, supports self-managed instances when they are reachable from the public internet. Hosting GitLab yourself is not the obstacle; the network it sits on can be. In an Anthropic-hosted environment, an instance that lives on a private network with no public address can't be connected. If yours is publicly reachable, open the **Advanced** tab of the **Connect GitLab** form and add the instance's hostname under **Allowed websites**.